**Claude Platform on AWS: no Verify step for CMEK**

Claude Platform on AWS does not offer a **Verify** step for customer-managed encryption keys (CMEK), so a key problem appears at the moment you attach the key. Print the policy and compare it with the one on the setup page:

```bash
aws kms get-key-policy \
  --region <REGION> \
  --key-id <KEY_ARN> \
  --policy-name default
```

If attaching keeps failing, look in CloudTrail in the key's account for the denied `kms:` event, which shows the calling principal and, for cryptographic calls, the encryption context. Correct the cause and click **Save** again.